A `cmek_preserve` record is the one exception to the rule that automated processing produces no Access Transparency events. It is written to the Compliance API Activity Feed when Anthropic preserves content beyond the standard retention window, whether a human reviewer or an automated safety pipeline initiated the preservation. This request lists those records:

```bash
curl --fail-with-body -sS -G \
  "https://api.anthropic.com/v1/compliance/activities" \
  --data-urlencode "activity_types[]=cmek_preserve" \
  --data-urlencode "limit=50" \
  -H "x-api-key: $ANTHROPIC_COMPLIANCE_ACCESS_KEY" \
  -H "anthropic-version: 2026-10-21"
```